**Q: The thin line under section titles in S&P Global plugin tear sheets is a separate rule paragraph, right?**

It isn't. In the tear-sheet skill of the S&P Global plugin (anthropics/financial-services), `createSectionHeader(text)` returns one paragraph, and the line is a bottom border on that same paragraph. The title text is bold, size 22 (11pt), in the PRIMARY color 1F3864. Spacing is 240 before, which is 12pt, and 0 after. The border uses `BorderStyle.SINGLE` at size 1 in the table border color, CCCCCC:

```javascript
spacing: { before: 240, after: 0 }, // 12pt before, 0pt after
border: {
  bottom: { style: BorderStyle.SINGLE, size: 1, color: COLORS.TABLE_BORDER },
},
```